Building all 200 features in Anthropic's Autonomous Coding Agent Demo typically requires many hours of total runtime across multiple sessions, so a faster demonstration needs fewer features. The figure of 200 was chosen for comprehensive coverage and is written as a "200 features" requirement in a prompt. To shorten a run of this `autonomous-coding` quickstart from anthropics/claude-quickstarts, lower that number in the prompt used for the first session, which is `prompts/initializer_prompt.md`.